**Q: Not much of a shell person here. Which file holds my Claude API key so that `ant` finds it tomorrow too, on Mac or Linux?**

It depends on your shell. The `ant` CLI reads the key from the `ANTHROPIC_API_KEY` environment variable, so add an `export` line to the shell's startup file and reload that file with `source`.

For zsh, the file is `~/.zshrc`:

```bash
echo 'export ANTHROPIC_API_KEY=sk-ant-api03-...' >> ~/.zshrc
source ~/.zshrc
```

For bash, it's `~/.bashrc`:

```bash
echo 'export ANTHROPIC_API_KEY=sk-ant-api03-...' >> ~/.bashrc
source ~/.bashrc
```

Replace `sk-ant-api03-...` with your key from the Claude Console. Be aware that while this variable is set, it takes precedence over the CLI's active profile.